**Q: Beginner here. Do I start the MCP server in another terminal first, or can my Rust client start it for me?**

In the Model Context Protocol (MCP) client tutorial for Rust, the client starts it. `connect_to_server` launches the server as a child process from the command and arguments given on the command line:

```rust
if self.session.is_some() {
    bail!("Client is already connected to a server");
}

let mut command = Command::new(&server_args[0]);
command.args(&server_args[1..]);

let process = TokioChildProcess::new(command)
    .with_context(|| format!("Failed to spawn server process for {:?}", server_args))?;
```

The first argument becomes a tokio `Command`, and the remaining ones are passed through `command.args`. `TokioChildProcess`, from the `rmcp` Rust MCP SDK's child-process stdio transport, wraps that command. Calling the method while a session already exists fails with "Client is already connected to a server".